**Configuring a `PreToolUse` hook in the Claude Agent SDK (TypeScript)**

A `PreToolUse` hook intercepts a tool call before it executes. It is configured under `hooks` as an array of entries, each with a `matcher` string naming the tools and a `hooks` array of async functions. A function returns `{ continue: true }` to allow the call, or `{ decision: 'block', stopReason: '...', continue: false }` to deny it.

```typescript
hooks: {
  PreToolUse: [
    {
      matcher: "Write|Edit|MultiEdit",
      hooks: [
        async (input: any): Promise<HookJSONOutput> => {
          // Validation logic
          // Return { continue: true } to allow
          // Return { decision: 'block', stopReason: '...', continue: false } to deny
        }
      ]
    }
  ]
}
```